Jackson 2.19.4 is the version that the Anthropic Java SDK depends on by default for JSON serialization and deserialization. Other releases work too, because the SDK is compatible with Jackson 2.13.4 or higher. When the SDK detects an incompatible Jackson version at runtime, it throws an exception. One way this happens is that a project's Maven or Gradle config overrides the default version with an incompatible one.